The owner of a university lab's Claude Team plan has already added a GitLab configuration. The lab's plugins live in a project several subgroups deep, and he wants researchers to get them in Claude.

He now adds a GitLab-synced plugin marketplace, a beta feature for distributing plugins on Team and Enterprise plans. Projects in nested subgroups work.

1. Open Organization settings > Plugins & skills and click the "Marketplaces" tab.
2. Click "Add," then select "Sync from GitLab."
3. In GitLab repository URL, enter the project's HTTPS URL, for example `https://gitlab.example.com/platform/claude-plugins`.
4. Leave Sync automatically on if pushes should trigger a sync.
5. Choose the Default access for the marketplace's plugins.
6. Click "Create."

Before creating anything, Claude reads the project's default branch and validates the marketplace file. The new marketplace is named after the project path.